# An inventory of outbound traffic from Claude Code

Claude Code produces several streams of network traffic that differ in content, destination, and controls. Four of them are compared here.

**Model requests.** Local Claude Code sends all user prompts and receives all model outputs over the network, under TLS 1.2+ encryption. This is how it interacts with the language model, and it is compatible with most popular VPNs and LLM proxies.

**Usage metrics.** These record latency, reliability, and usage patterns. Both Anthropic and third-party logging infrastructure receive them over TLS. Code, prompts, and file paths are never part of them. `DISABLE_TELEMETRY=1` opts out, and it also disables feature-flag evaluation, so Remote Control can become unavailable.

**Error reports.** These carry error messages and stack traces from Claude Code's own internals. A third-party error tracking service receives them over TLS, but only after Claude Code has redacted known patterns of secrets, file paths, email addresses, and other personal information on your machine. `DISABLE_ERROR_REPORTING=1` opts out and does not affect feature-flag evaluation. Reports are sent only for Claude Pro, Max, or Ultra sign-ins on v2.1.198 or later that connect directly to the Claude API, in organizations without a zero data retention or HIPAA agreement.

**Cloud session traffic.** In an Anthropic-hosted cloud session, where shell commands and file edits run in an Anthropic-managed virtual machine, outbound traffic from that machine is passed through a security proxy for logging and abuse prevention.